Six months into a university's Claude Cowork rollout, program lead Naledi sees requests for new app links arriving by hallway chat, and the shared library holds instructions that nobody has touched since spring. She searches the admin settings for a switch that fixes this.

Some Claude Cowork governance happens in-product, and some requires manual processes outside it. Anthropic advises planning for both and names three ongoing practices:

- Maintain an allowlist of approved connectors (links to apps and services), and route new requests through the standard change management process.
- Run quarterly curation reviews to archive stale skills (instruction sets that Claude loads for specialized tasks) and promote high-value workflows to official plugins. Champions, the enthusiastic adopters in each team, can drive these reviews.
- Review data policies and audit cadences at each stage of rollout as the user base expands.